**Which verdict wins when several rules disagree**

One ad can fire a flag rule and a block rule while leaving a third rule undetermined. In the Claude Cookbook content moderation engine, the fired block rule decides and the verdict is `block`. With no fired block rule, any fired rule gives `flag`. If nothing fired but some rule is unknown, the result is `needs_review`, and `approve` is reached only when no rule fired and none is unknown. This ordering is built into the Python function `evaluate(rules, fields, context=None)`, called here on the guide's synthetic `demo_rules` list:

```python
evaluate(demo_rules, {"bonus_amount_usd": 1500}, {"state": "NJ"})
```